To see whether a recent turn's missing content has shown up in a local session transcript, start over at the first page of the Compliance API's Retrieve local session messages endpoint. Reusing a saved `next_page` cursor is unreliable, since it may not return the turn again. Do not count on the old message `id` for matching either, because arriving messages can carry different ones. This procedure applies to `content_unavailable` turns whose reason is `not_yet_available`.